After years of building websites for small shops, Tomás has clients asking for AI features. He has picked up scattered tips from videos, and he can't tell which topics he is missing or what order to learn them in.

Claude Academy's course "Building with the Claude API" gives him a single path. Its teaching modules run in this order:

1. Accessing Claude with the API
2. Prompt evaluation
3. Prompt engineering techniques
4. Tool use with Claude
5. RAG and Agentic Search (RAG is retrieval augmented generation)
6. Features of Claude
7. Model Context Protocol (MCP)
8. Anthropic apps - Claude Code and computer use
9. Agents and workflows

Tomás can start at the first module, which includes getting an API key and making a request, and continue to agents and workflows. He can also compare the list with what he already knows to find his gaps.